**Worked example: a stable company with two business units**

Suppose a user asks Claude, working with the dcf-model skill from Anthropic's anthropics/financial-services repository, for a discounted cash flow (DCF) valuation of a long-established company that runs two business units. Two of the skill's common variations are relevant.

**Finding the data.** For historical financials, Claude first checks for MCP servers (data connectors) such as Daloopa. If none offers the data, it asks the user, and if that also fails it extracts figures by hand from 10-Ks filed on SEC EDGAR. For the stock price, beta and similar market metrics, it checks MCP servers, uses web search or fetch, and requests anything specific from the user.

**Splitting the business.** Because the company has multiple segments, the skill recommends one DCF per business unit. The units get different growth rates and margins, the results are added up in a sum-of-parts valuation, and synergies are considered.

**Choosing ranges.** For a mature or stable company, the skill points to a 3-5 year projection, growth of GDP +1-3%, stable margins and a weighted average cost of capital (WACC) of 7-9%. Attention goes to cash generation and capital allocation.

**Validating.** Take a WACC of 8% and terminal growth of 3%: growth is below WACC, so that test passes. A terminal value equal to 60% of enterprise value sits inside the 50-70% band, and a 25% tax rate sits inside 21-28%. Had OpEx been computed from gross profit, it would fail the checklist, which requires revenue as the base. The file name must match `[Ticker]_DCF_Model_[Date].xlsx`.